**Q: What homework did Fiona Fung leave engineering leaders with in her AI-native org talk?**

She asked them to find one piece of their engineering workflow that they might automate or even drop altogether. Fung, Director of Engineering for Claude Code and Claude Cowork, closed her Code w/ Claude SF 2026 talk on running an AI-native engineering org with that question. Both options had come up earlier in the talk. For automation, she described having Claude summarize customer feedback channels every morning in the background, a ritual she used to do by hand. For dropping a process, she told of a weekly review meeting on a team she was once on, which was canceled once she asked why it was being held.